`resources` is the argument of `$client->beta->sessions->create()` that mounts uploaded files in a new Claude Managed Agents session. Each file entry is built with `BetaManagedAgentsFileResourceParams::with()`, which takes the `fileID` of an earlier upload and the `mountPath` for it. The agent and environment must already exist. This code needs Claude PHP SDK 1.0.0 or later, since earlier versions require a `type:` argument on most `::with()` calls.

```php
use Anthropic\Beta\Sessions\BetaManagedAgentsFileResourceParams;

$session = $client->beta->sessions->create(
    agent: $agent->id,
    environmentID: $environment->id,
    asyncTools: ['type' => 'enabled'],
    resources: [
        BetaManagedAgentsFileResourceParams::with(
            fileID: $file->id,
            mountPath: '/data.csv',
        ),
    ],
);
```